Each session in Claude Managed Agents (beta) can authenticate to Model Context Protocol (MCP) servers with its own credentials, while the agent definition holds only server names and URLs. The developer registers the credentials one time in a vault, a credential collection identified by an ID, and points to it when starting the session. In the Python SDK, a session for a previously created agent and environment receives the vault like this:

```python
client.beta.sessions.create(agent=agent.id, environment_id=environment.id, vault_ids=[vault.id])
```

The parameter holding the list of vault IDs is `vault_ids`.